One container runs everything for a warehouse shift-report summarizer: the main service built on the Anthropic SDK and a small cURL script that checks whether each customer is still linked. The developer plans to set the script's access token as a container-wide environment variable.

That plan has a side effect. In Claude Platform OAuth (beta), the cURL call to `GET /v1/user_profiles/{id}` reads the operator service account's access token from `ANTHROPIC_AUTH_TOKEN`:

```bash
-H "authorization: Bearer $ANTHROPIC_AUTH_TOKEN"
```

The Anthropic SDK and CLI also pay attention to that variable. When it is set, they use it in place of Workload Identity Federation, the mechanism through which the workload gets its service account token. A container-wide setting would reach the main service too. The developer should set `ANTHROPIC_AUTH_TOKEN` only where cURL runs and leave it out of the environment that the SDK and CLI see.